**`max_tokens` on a request that thinks**

`max_tokens` in a Claude Messages API request has to cover Claude's reasoning as well as its reply, because thinking counts toward it. Thinking is the work Claude does on a problem before answering. Pick a value with room for both, as in this Python call to Claude Opus 5.6:

```python
response = client.messages.create(
    model="claude-opus-5-6",
    max_tokens=16000,
    thinking={"type": "adaptive"},
    messages=[{"role": "user", "content": prompt}],
)
```

Here the 16000 tokens are for the thinking and the answer together.